**Claude Mythos 5.1: history-editing enforcement depends on the platform**

Claude Mythos 5.1 enforces the history-editing check for every account on three platforms: the Claude API, Vertex and Foundry. The check returns a 400 for a thinking block whose system prompt, tool list or earlier messages have since changed. On other platforms, Claude Mythos 5.1 follows the looser rule that Claude Fable 5.1 and Claude Opus 5.5 follow. There the 400 always comes when `thinking.block_binding.prefix_mismatch_behavior` (beta `thinking-binding-controls-2026-08-01`) is `"error"`, and it possibly comes when that field is unset.